**Q: CI status in the Claude Code desktop app: possible?**

Yes, for code hosted on GitHub. As of the update Anthropic announced on February 20, 2026, Claude Code on desktop lets you monitor pull request (PR) status directly in the app. After you open a PR, Claude Code tracks its status, and that includes whether CI checks (the continuous integration checks that run on the PR) pass or fail. Under the hood, Claude Code uses the GitHub CLI, GitHub's command-line tool, to do this tracking, and you see the results without leaving the desktop app.